**On** is the **Steward** setting that lets Claude's PR Steward start by itself in a repository. It starts when an eligible pull request is opened, reopened, or marked ready for review. It also starts at the next push to an open pull request that it hasn't started on before. A pull request from a bot that the repository lists for PR Steward is treated differently: PR Steward starts only after a check fails or when someone asks. **On (including drafts)** behaves identically and adds draft pull requests.